**`Claude Code process exited with code N` (Claude Agent SDK, TypeScript)**

A message such as `Claude Code process exited with code 1. stderr: <tail of the CLI's stderr>` is how the TypeScript Claude Agent SDK reports a nonzero exit of the Claude Code CLI. It arrives as a plain `Error` that rejects the `for await` loop over `query()`'s messages. No SDK error class exists for it, so wrap the loop in `try`/`catch` and match on the message.

```typescript
try {
  // messages is the value returned by query()
  for await (const message of messages) {
    console.log(message);
  }
} catch (error) {
  if (error instanceof Error && error.message.includes("Claude Code process exited with code")) {
    console.error(error.message);
  }
}
```